The same string has to appear twice when a Managed Agents agent is wired to an MCP server in PHP: once as the server's `name` and once as the toolset's `mcpServerName`. The server entry, which also holds the URL and no authentication, is built with `BetaManagedAgentsURLMCPServerParams`. The toolset entry is built with `BetaManagedAgentsMCPToolsetParams`. The Claude PHP SDK keeps these beta classes in the `Anthropic\Beta\Agents` namespace, and versions before 1.0.0 expect `type:` on most `::with()` calls.

```php
use Anthropic\Beta\Agents\BetaManagedAgentsMCPToolsetParams;
use Anthropic\Beta\Agents\BetaManagedAgentsURLMCPServerParams;

$server = BetaManagedAgentsURLMCPServerParams::with(
    name: 'github',
    url: 'https://api.githubcopilot.com/mcp/',
);

$agent = $client->beta->agents->create(
    name: 'GitHub Assistant',
    model: 'claude-opus-5-6',
    mcpServers: [$server],
    tools: [BetaManagedAgentsMCPToolsetParams::with(mcpServerName: 'github')],
);
```